**User input during Claude Code's agentic loop**

Claude Code's agentic loop, the cycle of gathering context, taking action and verifying results, stays open to the user the whole time it runs. At any point the user can do three things: add context, interrupt, or steer the model. Each of these helps guide Claude toward the user's goal, and none is restricted to a particular stage of the loop.